`crm-hygiene` is a skill in the Zeeg plugin for Claude that keeps the Zeeg CRM clean through the Zeeg MCP tools. It finds people and companies whose records are duplicated or incomplete, fills missing fields from booking and form context, and links people to the companies that they belong to.